Someone starting from no QuickBooks account can create one in minutes from within Claude, then link bank accounts and cards. Sales can also be brought in from systems such as Shopify, PayPal, Stripe, and Square. The guided setup comes from QuickBooks in Claude, the plugin that Anthropic and Intuit built together.